Up to 20 predefined agents can be made available for a Claude Managed Agents agent to spawn as session threads when it is configured through Anthropic's Terraform provider (public beta). If none are wanted, the list can be left at its default of null or written as an empty list, and the two are equivalent. The list in question is `predefined_agents`, at the path `multiagent.multiagent_20261001.subagents.enabled.predefined_agents` of the `anthropic_beta_agent` resource.

```terraform
multiagent = {
  multiagent_20261001 = {
    subagents = { enabled = { predefined_agents = [] } }
  }
}
```